A contractor finished moving a library's catalogue application onto a new architecture late on Friday, and the build notes say everything works. Tomasz, who has to sign off on Monday, wonders whether to trust the notes or check for himself, and when that check should happen.

In the code-modernization plugin for Claude Code, the check is the `modernize-verify` command, and it belongs after one of the three building steps: `transform`, `uplift` or `reimagine`. These cover a rewrite, a move to a newer version of the same stack, and a rebuild as new services. The command's instructions say to run it in a fresh session where possible. Its reasoning is stated plainly: "what the build left behind is a claim, and this command re-runs it." So Tomasz would open a new Claude Code session and run `/code-modernization:modernize-verify` with the system's name, instead of relying on the notes.